The batch refusal retry pattern on Claude Platform finds results with the stop reason `refusal` in a Message Batch and sends those requests to another model. Its supported models are `claude-fable-5-2`, `claude-mythos-5-2`, `claude-fable-5-1`, `claude-mythos-5-1`, `claude-fable-5`, `claude-mythos-5`, `claude-opus-5-6`, `claude-opus-5-5`, `claude-opus-5`, `claude-sonnet-5-6`, `claude-sonnet-5-5` and `claude-haiku-5-5`. The list has twelve model IDs, with a single Haiku entry and two Sonnet entries.